Switching an Amazon Bedrock retention mode to `none` can cut off access to a model you serve, since in that mode Bedrock blocks models that would store requests or responses. While setting up zero data retention (ZDR) for your customers, look at what each AWS account or project serves before touching the setting. If the answer includes Claude Fable, which `none` can block, make no change and get in touch with your Anthropic account team instead.